Step 4 of the outreach-composer skill in Anthropic's Small Business plugin is a self-check called the slop test. Before showing anything to the owner, Claude is to run every draft against `reference/slop_test.md`, a file that catches the specific patterns that make copy read as machine-written. The skill says this step is not optional and not a formality, because it is the difference between copy that gets sent and copy the owner rewrites by hand.